Automation, Augmentation and Agency are the three ways of engaging with AI that Claude Academy names in its course "AI Fluency: Framework & Foundations". In Automation, the AI completes specific tasks from instructions. In Augmentation, person and AI collaborate as partners. In Agency, the person configures the AI to work independently on their behalf.